A redirect in front of Keycloak, or a 45-second gap between its clock and those of the deployment's servers, means the environment isn't ready for grants from self-hosted Claude Managed Agents. Keycloak needs a non-redirecting `https` address and a clock difference under 30 seconds. The administrator also collects four inputs in advance: the exact URL of the MCP server, the names of its scopes, the issuer URL of the deployment, and the deployment's key set file. Together, these are the prerequisites for the realm setup.